**Q: Does forced tool use still work once async tools are in a Claude request? I force a tool call so that one of my own tools always runs.**

Forcing tool use is supported with async tools in the Messages API, under the condition that the model and the thinking setting allow forced tool use. Where that combination doesn't allow forcing, async tools don't provide it.

Your assumption needs one adjustment, though. A forced choice can pick the wait tool, the tool Claude calls to wait while async work is running. Forcing tool use therefore doesn't always mean that one of your own tools gets called, and your loop should be ready to handle a wait call in the response.